**Q: Is there a way to get Claude Code in my terminal without dealing with npm and Node versions? My machine's Node is ancient and npm keeps throwing permission errors.**

Yes, use the Claude Code native installer:

```bash
curl -fsSL https://claude.ai/install.sh | bash
```

It helps with both of your problems. Claude Code requires Node 18 or later, and an older version leads to "Node version not supported" or a silent crash at launch. The native installer bundles its own runtime, so that issue is avoided entirely. It is also an alternative to npm when an npm install fails with EACCES / permission denied, an error that usually comes from installing with sudo or from a root-owned global npm directory.